The maintainer of a newsletter tool has a working stream handler that collects tool arguments from Claude API responses. She wants long articles to show up sooner, but she has budgeted a week to write a second handler for whatever new event format that might involve.

No second handler is needed. Fine-grained tool streaming, turned on by setting `eager_input_streaming` to `true` on a user-defined tool in a streaming request, uses the same streaming messages events as standard tool use. The input still comes as `input_json_delta` events, each with a `partial_json` string fragment, and the fragments joined together form the full tool input. Her code keeps concatenating them and parsing on `content_block_stop`.

What differs is the guarantee. The server sends the fragments without buffering or validating them, so the joined string might not be valid JSON, and the parse needs a guard.